**How to connect a PHP application to Claude on Google Vertex AI**

Teams that run on Google Cloud can stay with the Anthropic PHP SDK. It supports a Vertex AI client, as it does clients for Amazon Bedrock and Microsoft Foundry. The Agent SDK is not available for PHP, so plan the application around the SDK's clients.

**Step 1: add Google's authentication package.** The Vertex AI client needs it in addition to the SDK.

```bash
composer require google/auth
```

**Step 2: build the client through its factory method.** `Vertex\Client` keeps its constructor private, which rules out `new`. Call the static `fromEnvironment()` method and pass a region and a project ID as named arguments.

```php
use Anthropic\Vertex;

$client = Vertex\Client::fromEnvironment(
    region: 'global',
    projectId: 'my-project-id',
);
```

Replace `my-project-id` with the ID of your own project.

**Step 3: read replies by block type.** A message's `content` is a list of blocks, and only the blocks whose `type` is `'text'` should have their `->text` read. Keeping that check in a small function means that no caller has to remember it.

```php
function printAllText($message): void
{
    foreach ($message->content as $block) {
        if ($block->type === 'text') {
            echo $block->text;
        }
    }
}

function printFirstText($message): void
{
    foreach ($message->content as $block) {
        if ($block->type === 'text') {
            echo $block->text;
            break;
        }
    }
}
```

The first function outputs every text block. The second differs only by `break;`, which ends the loop once a single text block has been printed.